**I cut my agent's prompt prefix way down by hiding reference docs and tools until they're needed. So my Claude API bill per task drops too, yes?**

Not necessarily. What you did is called progressive disclosure: the model gets only essential context upfront and reaches the rest through tools. It shrinks the prefix, but the model may spend more tokens finding the deferred context than it would have spent reading it at the start. A manual behind a lookup tool, for instance, costs a tool turn each time it is consulted.

Whether you come out ahead depends on the shape of your agent's trajectory, that is, the sequence of turns and tool calls a task takes. Run your own eval before and after the change and compare cost per task.